**Missing or invalid custom headers under SEP-2243**

Custom headers declared with `x-mcp-header` mirror MCP tool parameters into `Mcp-Param-{Name}` HTTP headers on the Streamable HTTP transport. SEP-2243, a Model Context Protocol proposal created 2026-02-04, classes a client as non-conforming if it omits such a header while the value is present in the body, and the server MUST reject that request. Rejections for missing or invalid custom headers use HTTP `400 Bad Request` together with JSON-RPC error code `-32001` (`HeaderMismatch`). The SEP is a Final, historical record; the current specification prevails.